**I put `listen_addr` under `gateway.config` in my MCP tunnel's values.yaml and nothing changed. Are proxy settings ignored by the Helm chart?**

Most are honored, but you picked one of three that aren't. In the Anthropic Helm chart for Claude Platform MCP tunnels (research preview), whatever you place under `gateway.config.*` is passed through to the proxy's configuration file. Typical fields to adjust this way are `upstream.allowed_ips`, `log_level` and `upstream.tls`.

The exceptions are `listen_addr`, `tls.cert_file` and `tls.key_file`. The chart always supplies these three itself, so a value for any of them in `gateway.config` does nothing. The proxy configuration reference lists every available field.